The rubric reference for hiring-screener, a skill in Anthropic's Small Business plugin, gives Claude a sequencing rule: "Do not read resumes before the rubric exists." The rubric is the list of what the job actually requires. According to the reference, once the candidates have been seen, the rubric ends up written to fit whoever looked good, an order it calls exactly backwards and impossible to defend later.